Migration from extended thinking to adaptive thinking in the Claude Messages API takes three edits: drop `budget_tokens`, change the `thinking` type from `"enabled"` to `"adaptive"`, and choose an effort level.

```python
# Before
thinking={"type": "enabled", "budget_tokens": 10000},
# After
thinking={"type": "adaptive"},
```

These Python arguments show the first two edits. Some behavior changes with the switch, and Anthropic's extended thinking migration guide describes it. Extended thinking is deprecated, and Claude 4.7 and later models reject it.